An application on the Claude API that already sends `server-side-fallback-2026-07-01` has no need for a second header to redeem a refusal's credit token on a retry. The same is true if it sends `server-side-fallback-2026-06-01`, `fallback-credit-2026-06-01` or `fallback-credit-2026-07-01`. This choice of four also holds on Microsoft Foundry, Claude Platform on AWS and Claude Models on Google Cloud (Anthropic managed). A single one of these values enables fallback credit, the beta Messages API feature that cuts the cost of retrying a refusal on another model.